Some Claude Managed Agents jobs end in a single thing you can check: a finished report, a PR, an artifact. For these, the platform offers a grade-and-revise loop. You supply a rubric of criteria, the harness scores every iteration against it, and the agent keeps revising until the work passes. To get this loop, start the session with a `user.define_outcome` event rather than a `user.message` event, which makes it the default opening for such jobs.